**Sending the leftover budget once is not enough**

A client summarizes its conversation history, works out how much of the token allowance is left and includes that number in the next Claude API request. The requests that come afterward need the number too, since the server does not remember what was spent on the removed messages. The number is `remaining` inside `task_budget`, the advisory budget for an agentic loop, and it goes out with each request following client-side compaction. Models such as `claude-sonnet-5-6` support this beta through the `task-budgets-2026-03-13` header.